**Connectors in Claude versus file uploads**

Connectors let Claude pull data directly from tools such as Google Drive, Zendesk or Intercom. An uploaded file, by contrast, gives Claude only a snapshot of the data at one moment, and that snapshot can go stale. With connectors added, work such as customer personas reflects current information, and nobody has to export and upload files manually each time.